**Which MCP extension owns `tasks/` and `resultType: "task"`**

An MCP method whose name begins with `tasks/`, or a notification whose name begins with `notifications/tasks/`, sits in a reserved namespace. So does the value `"task"` when it appears in `resultType`, the field that discriminates among result shapes, and so does the label `io.modelcontextprotocol/tasks`. All four are set aside for the Tasks Extension, which defines pollable handles for asynchronous tool calls. The reservations are stated in SEP-2663, created 2026-04-27, a Final proposal that does not reflect later updates to the specification.